An engineering manager is asked by his director how they would tell whether automated CAD variant generation is worth keeping. He needs measures that fit the work.

The `design-space-explore` skill in the Claude for Manufacturing plugin names two metrics for itself: configurations evaluated per program, and design cycle time.

Both follow from the problem the skill addresses. By its own description, modeling one design at a time by hand means evaluating three to five options and picking the best of a small set. The skill instead generates many variants at once in Autodesk Fusion, by applying changed parameters to a model the engineer already has. The manager would therefore track how many configurations each program gets to evaluate and how long the design cycle takes. The skill does not run the analysis itself, so an analysis tool or a person does the evaluating.